The `sources` field, present on every Slack channel or workspace object that the Claude Tag API returns, identifies the level behind each setting's value. C# and Go name it `Sources`. For all settings other than instructions, the result depends on the kind of read. With stored values, a set setting points to the channel or workspace itself and an unset one has `null`. With the values that apply after inheritance, it points to the level that sets the value, or to `{"type": "default"}` when none does. The API is in beta for Claude Enterprise organizations only.